Coming from Java, where Claude's arguments arrived as a ready-made object, a developer joins a C# team building a catering cost estimator. She looks for the class that holds the two amounts to be added and finds none.

The usual C# pattern for the tool runner, the beta SDK helper that runs tools when Claude calls them, has no typed input object. A `BetaRunnableTool` has a `Run` delegate written `(toolUse, _) => { ... }`. Each argument is looked up by key in `toolUse.Input` and read with `.GetDouble()` for a number or `.GetString()` for text. The result goes back as a string through `Task.FromResult<BetaToolResultBlockParamContent>(...)`:

```csharp
Run = (toolUse, _) =>
{
    var a = toolUse.Input["a"].GetDouble();
    var b = toolUse.Input["b"].GetDouble();
    return Task.FromResult<BetaToolResultBlockParamContent>($"{a + b}");
},
```

The keys `"a"` and `"b"` are the property names declared in the tool's `InputSchema`, and the interpolated string encodes the numeric total as text.